**Security posture `section` values**

*Grouping Compliance API Security posture controls by `section`. Full list? Can I make it a strict enum?*

`section` names the group a security control belongs to, and it has 10 values:

```
identity_access
data_privacy
capabilities
connectors_integrations
chats_desktop_mdm
cowork_admin_console
cowork_desktop_mdm
claude_code_admin_console
claude_code_managed_settings
healthy_adoption
```

Avoid an enum that rejects anything else, because more values can be added. When your code meets a value it doesn't recognize, treat it as a section of its own, with its controls grouped under that new value. As examples of the current grouping, `sso_enabled` falls under `identity_access`, and `oauth_conditional_access` falls under `connectors_integrations`.